`APIStatusError` is raised by the Anthropic Python SDK when the API returns an error response. Two attributes carry the detail: `status_code` holds the status, and `response` holds the raw `httpx2.Response`, headers included. It is one of the subclasses of `anthropic.APIError`.

```python
import anthropic

client = anthropic.Anthropic()
try:
    client.messages.create(
        max_tokens=1024,
        messages=[{"role": "user", "content": "Hello, Claude"}],
        model="claude-opus-5-6",
    )
except anthropic.APIStatusError as e:
    print(e.status_code)
    print(e.response)
```